**Summary-indexed retrieval: recorded results**

Summary indexing, Level 2 of the Claude Cookbook guide to retrieval augmented generation (RAG) published July 2, 2024, embeds each chunk's heading, text and summary together. Over 100 evaluation questions, the recorded run ended with average precision 0.4533, average recall 0.7142 and average Mean Reciprocal Rank (MRR) 0.7733. The basic RAG baseline scored 0.43, 0.66 and 0.74 on the same three metrics, so all three rose. That run used Claude 3 Haiku for generation and Claude 3.5 Sonnet as judge, and the guide warns that absolute values will differ when the evaluation is re-run on current models.